**Q: Our Claude Desktop deployment uses Amazon Bedrock. I remember needing `toolSearchEnabled` to get tool search. Still required?**

Not if you set no custom base URL and run Claude Desktop v1.49585.0 (2026-09-08) or later. That release stopped suppressing Claude Code's experimental features on Claude API, Google Vertex AI, Amazon Bedrock, and Bedrock Mantle deployments without a custom base URL. Tool search became on by default there, and `toolSearchEnabled` was no longer needed to turn it on. On Vertex AI, that default applied with Claude 4.5 and newer models.

Some deployments were left unchanged: gateway deployments, Foundry deployments, and any of those four providers when placed behind a custom base URL.